A freelance architect in Toronto has been waiting for access to Anthropic's work agent, and her business partner in Zurich wants to know whether he can use it too. On December 10, 2026, Anthropic announced that Claude Duet, its proactive agent for work, was out of research preview and available with no waitlist in more than 150 countries. It was offered on iOS, Android, Mac, and the web to Pro, Max, Ultra, and Team subscribers. The Zurich partner was excluded at that date: the release did not cover the EEA, the UK, or Switzerland, where Anthropic said it was working to add support. A company on an Enterprise plan had a different route. It could request private beta access by reaching out to its account team or by filling out Anthropic's contact sales form.